# How Champion Kit reads a repository

The Champion Kit plugin for Claude Code gives the job of reading to a helper agent named `repo-scout`. Five commands delegate to it: `maturity`, `patterns`, `hackathon`, `climb` and `faq`.

The agent's abilities are narrow. It can read files, but it has neither a shell nor file-editing tools. Its input is restricted to the repository and to files the user approved, such as a git history export or transcripts the user chose to share. Its output is restricted as well: a report holds only counts, citations and words drawn from fixed lists.

The calling command then checks the report. If any value is not in a safe form, the command discards the entire report. It never runs the reported values as commands, and it shows each finding to the user for confirmation before that finding is used.

The plugin adds no hooks and no MCP servers. Some commands can read through tools the user already has, such as `git`, the `gh` CLI or connectors, and they are written to ask first. Any export is placed in a new temp folder outside the repository, and the command deletes the files it created once it finishes.

One safeguard depends on the Claude Code mode in use. The plugin's README says to run it in Manual mode (`default`) or accept-edits mode. In those two modes, Claude Code asks before `repo-scout` or any other tool reads a file outside the working directories, such as `~/.ssh`. Auto mode and bypass-permissions mode can skip that prompt, so the README says not to use them with this plugin.